**The HighQ plugin for Claude: an overview**

HighQ is a plugin listed on the Claude marketplace under the tagline "Securely search your HighQ matter data". It connects Claude to the matters that a team already manages in HighQ, so that the context of a legal matter can be brought directly into Claude workflows.

The plugin retrieves data from three kinds of HighQ content: files, folders and iSheets. Its marketplace listing gives four examples of the material involved, namely a matter tracker, a due diligence review, client documentation and a contract register.

Two conditions govern that retrieval. Access is read-only, so the connection is for fetching HighQ data and not for changing it. According to the listing, access also always follows the user's existing HighQ permissions.

Claude reaches HighQ through tools, which are the named operations that the plugin makes available. The listing names 18 of them. Four concern files and folders:

- `get_file_metadata`
- `get_file_text`
- `list_files`
- `list_folders`

Alongside these sit `list_favourites` and the search tool `search_content`. The remaining twelve tools cover iSheets, sites, users and audit events. Every one of the 18 names begins with `get_`, `list_` or `search_`, which is consistent with the read-only access that the listing describes.